Tidying up a genealogy site's comment checker, a developer wants one shared line of Python that pulls the list of broken rules out of Claude's JSON verdict. She compares Anthropic's two moderation examples and finds that they handle the `categories` field differently.

In both, `assessment` is the parsed JSON reply. The graded function, `assess_risk_level`, indexes the field directly for every message:

```python
violated_categories = assessment["categories"]
```

The yes-or-no function, `moderate_message`, first reads the Boolean verdict and looks for categories only when it is true:

```python
contains_violation = assessment["violation"]
violated_categories = assessment.get("categories", []) if contains_violation else []
```

The second form yields an empty list for a clean comment and also for a reply without the key. The first form depends on the key being present. Her shared line has to pick one of these behaviors deliberately.